**Q: New to Zoho here. I've got both Zoho Books and Zoho Desk. What ID does business-pulse need for the finance calls, and can one ID serve both?**

In the business-pulse skill of Anthropic's Small Business plugin, every Zoho Books call takes an `organization_id`, and that value comes from the `list_organizations` tool. That applies to calls such as `list_bank_accounts` and `list_invoices` alike.

Zoho Desk is handled apart from this. It is a separate connector with a separate organisation ID, so the two IDs should not be treated as one. Desk also feeds a different part of the report: it supplies the support section, while Zoho Books supplies the Cash & Finance section.